`document_text_limit_exceeded` and `media_processing_failed` are the document and media error codes with HTTP status 400 on the Claude API's `POST /v1/messages/count_tokens` endpoint. That endpoint counts the tokens in a Message, including tools, images and documents, without creating the Message. Either code shows up in the response body as the value of `error.details.error_code`.